Logs at a language-learning app show that the backup expert model behind its grammar answers was called zero times last week. The cost per answer went up anyway.

With the advisor tool on Claude Platform (beta), the executor model that handles the request can consult a stronger model. The tool's definition is about 1,000 prompt tokens per request, and it adds cost even when no consultation happens. Anthropic saw this on GPQA Diamond, where a Claude Opus 5.5 advisor was consulted on none of the 198 questions, in two runs each, with no system prompt asking for consultations. Cost per question rose 12% for Claude Haiku 5.5 at its default `medium` effort and 25% for Claude Sonnet 5.5 at its default `high` effort, while scores stayed within run-to-run noise. The app can add a system prompt that asks for consultations and measure again.